A Shopify merchant who wants to know where shoppers are leaving the store, and which problem deserves attention before the others, can have that question examined from the store's URL. The Claude marketplace lists a plugin built for this kind of audit, which locates the drop-off points and says what to fix first. That plugin is named Shopify Sales & CRO Skills - Automations.app.